An account executive at a payroll vendor cares less about which companies appear than about who appears inside them. She wants senior finance people, and she wants them based near her office. She asks how her words about people get turned into search criteria.

The `/apollo:prospect` skill in the Apollo plugin for Claude Code and Cowork splits an ideal customer profile (ICP) description into company filters and person filters. It defines three person filters:

- Job titles map to `person_titles`.
- Seniority levels map to `person_seniorities`.
- Person locations map to `person_locations`.

Her titles, the level of seniority she wants, and where those individuals are located each have their own field. A person's location is distinct from a company's location, which the skill maps to the company filter `organization_locations`.